**How admins learn that administrative access has changed**

When directory sync switches a tenant administrator's account off or back on in Claude for Government, the change is reported by email. A message is also sent if directory sync alters the address of a Primary Owner or a tenant administrator, and if one administrator adds someone to the admin list or removes someone from it. The recipients of these notices are the people on the tenant administrator list.